`anthropic.APIError` is the widest error class in the Claude Python SDK. It catches error responses, error events in a stream, client timeouts, and connection failures before a response, but not a dropped stream. Narrower classes in the `anthropic` package are `APIStatusError` (every error response and stream error event), `InternalServerError` (every 5xx), and the per-status classes. A 402 has no class and is recognized through `status_code`. Here `ask()` is your function.

```python
try:
    ask()
except anthropic.APIStatusError as e:
    if e.status_code == 402:
        ...
except anthropic.APIError:
    ...
```